**Q: A coworker on Linux set `$TERMINAL` to control where Claude Code links open. I'm on Windows and mine come up in a PowerShell window. Can I do the same trick to get Windows Terminal?**

That variable is the fix for Linux. On Windows, the order in which a Claude Code `claude-cli://` deep link picks a terminal is fixed: Windows Terminal is preferred, then PowerShell, then `cmd.exe`.

Installing Windows Terminal is therefore the way to get links to open there instead of in a PowerShell or `cmd.exe` window. Once it is installed, you can test from PowerShell:

```powershell
Start-Process "claude-cli://open?repo=acme/payments&q=review%20open%20PRs"
```

On success, a new terminal window opens with Claude Code running and the prompt already in the input box.